**Highlighting just the cited passage in a long changelog**

*My UI highlights `cited_text`, and the whole changelog lights up. Will a prompt like "quote less" fix that?*

Restructure the content instead. In the Claude API, a citation to a `search_result` block covers whole text blocks, and `cited_text` contains exactly their text. One giant block means every citation returns everything. Splitting long content into logical blocks gives Claude finer citation boundaries:

```json
{
  "type": "search_result",
  "source": "https://docs.company.com/changelog",
  "title": "Product Changelog",
  "content": [
    { "type": "text", "text": "Alerts: added quiet hours." },
    { "type": "text", "text": "Dashboards: added custom metrics." },
    { "type": "text", "text": "Exports: added scheduling." }
  ],
  "citations": { "enabled": true }
}
```

A citation of the dashboards entry has `start_block_index` 1 and `end_block_index` 2, and its `cited_text` is that single line.